The `kid` header of a Claude Tag identity token tells a verifier which signing key to select from the JSON Web Key Set (JWKS). It matters because the signing keys for Federated agent access rotate. An organization running its own verifier should choose the key by `kid`, and on meeting an unfamiliar `kid` it should refetch the JWKS before rejecting the token. Most JWKS libraries already behave this way by default. Pinning a single key is a mistake. AWS and Google Cloud manage their own key caches.